**My RAG system tends to be wordy and never phrases things the way my reference answers do. I assumed a Claude judge like the one in the Cookbook would fail it for that. Would it?**

Wording and length did not decide the verdicts in the recorded run. In the end-to-end evaluation of the Claude Cookbook's retrieval augmented generation (RAG) guide (July 2, 2024), the judge, Claude 3.5 Sonnet, passed generated answers that preserved the substance of the reference answer, including ones that rephrased it or added detail.

Two things led to a verdict of incorrect: contradicting the reference, or missing one of its critical points. For example, an answer about image inputs listed the right file formats but failed because it left out base64 encoding and claimed that files could be uploaded directly.